**Q: How do I turn on Claude Science for my organization, and does it come with the usual identity controls?**

Claude Team and Enterprise plans include single sign-on (SSO) via SAML, SCIM for user provisioning, role-based access controls, and admin-managed plugin and skill marketplaces. Claude Science is governed from that same admin console.

The steps depend on the plan. A Team admin enables Claude Science under capabilities settings. An Enterprise admin has one step to complete first: scope Claude Science to specific groups via a role that has the Claude Science permission, and then enable the capability.